**Nightly cleanup script needs to visit each Claude Managed Agents session once. Simplest approach?**

Let the SDK do the paging. The Sessions API is in beta, and its list call comes with an auto-paginating iterator that keeps following the `next_page` cursor for you. In Python:

```python
for session in client.beta.sessions.list():
    print(session)
```

The Go SDK's equivalent is `client.Beta.Sessions.ListAutoPaging()`.

A single pass like yours suits the iterator, because it moves forward only. If you later need to return to an earlier page, that part is manual: take the `prev_page` value from the response and send it as the `page` parameter on a new list request.